**A `401` from a host other than the registered one**

If a Claude connector fails with "Authorization with the MCP server failed" and the `401` came from a hostname different from the one registered, look for a redirect. Running `curl -sI https://your-server.example.com/your-mcp-path` shows the status and `Location` header. A `3xx` status pointing at another host means the request reached its target with no credential. Claude follows such a redirect, but on the way it drops the `Authorization` header.